A Contributor who wants a message to Anthropic, PBC kept outside the contribution terms can conspicuously mark it, or otherwise designate it in writing, as "Not a Contribution." Without that designation, electronic, verbal, and written communication to Anthropic or its representatives counts. Examples include mailing lists, source code control systems, and issue trackers managed by or for Anthropic to discuss and improve the products it owns or manages (the "Work"). This is how the Claude for Legal Individual Contributor License Agreement v2.2 defines "submitted."